**If I accept a prompt to link two organizations in the Verification Portal and regret it, how do I unlink them?**

You can't undo a link yourself. For that reason, when the Verification Portal offers to link your organization to another one, stop and ask your Anthropic account team before you continue. Linking affects how the Platform Zero Data Retention terms take effect: accepting them in one linked organization can also turn on zero data retention (ZDR) in the others. A platform that offers ZDR to its customers from several organizations therefore separates eligible traffic in all of them before accepting, because accepting too early can give ZDR to customers who aren't eligible.